`stream_idle_timeout` is an Anthropic Ruby SDK setting that limits how long a started stream may go without receiving data. The default limit is 5 minutes, after which the stream fails. The value is given in seconds, and `nil` removes the limit. It can be set on the client or in the `request_options` of a request.

```ruby
# Fail a started stream after 60 seconds with no data:
anthropic = Anthropic::Client.new(stream_idle_timeout: 60)
```